**Fully ending a connection made with the older billing scope**

To shut down a connection and not just one token, an app in the Claude Platform OAuth beta must sometimes name the connection or the user profile. It sends `connection_id` (an `ocon_` ID) or `user_profile_id` (a `uprof_` ID) to `https://auth.claude.com/v1/oauth/revoke`. This is necessary where the customer approved the deprecated `org:billing_attribution` scope, because revoking such a connection's access token affects only that token. The app should also expect that an access token issued under this scope might stay usable until its expiry, even with the connection gone.